**Q: How does `build-agent` check it understood my task? Lots of back-and-forth?**

It is meant to take one pass. In Anthropic's Small Business plugin, the `build-agent` skill's capture guide tells Claude, after extracting a task from the conversation, to confirm its shape in a single block: the numbered steps, the rules it picked up, and one question at the end. The guide sums this up as "One block, one question." Its example, about carrier commissions, reads:

```
Here's what I think this is:

  1. Pull the carrier commission file from the monthly email
  2. Match each line against what's booked in the CRM
  3. Flag anything off by more than USD 5
  4. Draft a chase email per discrepancy, one per carrier
  5. You review and send

Rules I picked up: skip anything under USD 50. Anything over USD 500 you want to
look at yourself before it's chased.

Right?
```